Planning an upgrade across several clouds starts with checking where the new API version exists. On Amazon Bedrock the answer depends on the model, since Claude 4.7 and later models received it and earlier Claude models remain on their current version. Microsoft Foundry, Claude Platform on AWS, the Claude API, and both forms of Claude Models on Google Cloud (Anthropic managed and Google managed) were all included in the release. That coverage describes Claude API version `2026-10-21`.